# Troubleshooting: A Refusal Came Back Although Fallback Was On

**Symptom.** A Claude API request uses server-side fallback (beta header `server-side-fallback-2026-07-01`), which retries refusals on another model, yet the response is a refusal with no further attempt. The causes below involve tools and schemas.

**A tool-use block was open on a stream.** Fallback models can call tools, but a streamed refusal is not retried while a client, server or MCP tool-use block is unfinished. The refusal is returned, and the block's input can be cut off. The refusal can still have a token for a retry of your own. A non-streaming request with no schema is retried at this point.

The remaining causes concern structured outputs or strict tool use, and apply when the requested model or a fallback model is later than Claude 5.5.

**Earlier output didn't match the schema (streaming or not).** If the mismatched output was a tool call, the refusal has no fallback credit token. If it was JSON output, redeeming the token can fail with a 400 error. After that 400, check whether a server tool ran. If none did, send the request again without the token. If one did, pass the error to your caller, since retrying would run and bill the tool a second time.

**The fallback model can't be held to the schema (streaming or not).** The requested model accepts the schema, but the API can't enforce it on the fallback model. Look for a keyword that isn't part of JSON Schema, or a request over the fallback model's schema limits, which are stricter on Claude 5.5 and earlier models. No up-front rejection warns you.

**Stream-only schema cases.** Fallback also stops when the refusal cuts off a strict tool call, or when text was already delivered and the request has a JSON output format.